**Q: Is a URI enough for Claude to fetch an MCP resource in the Python Agent SDK, or does it need more? Also, what's the tool called?**

The tool is `ReadMcpResourceTool`, with the `Tool` suffix as part of the name, and a URI isn't its only input. It takes two strings: `server`, the name of the MCP server, and `uri`, the URI of the resource to read. Both are typed as plain `str`. When you inspect these tool calls in your Python code, expect input in this form:

```python
{
    "server": str,  # The MCP server name
    "uri": str,     # The resource URI to read
}
```